**Q: I'm curious about the handoff. A customer is stuck on a form and an agent is somewhere else entirely, so how do they end up in the same Zoom Cobrowse session?**

They connect through a PIN. The workflow example in the Form Completion Assistant use case, from the partner-built Zoom plugin in Anthropic's knowledge-work-plugins repository, follows a customer filling in a four-step loan application. Confused at step 2, the customer clicks "Need Help?" on the form and receives a PIN, shown in the example as 123456. The customer then calls support and asks for help with the loan application. The agent opens a case, enters that same PIN and joins the co-browsing session.